**Q: We're building our own meeting screen in a web app, with a live participant list and a highlight on whoever is talking. I assumed the Meeting SDK approach is the right one for that. Is it?**

Yes. The partner-built Zoom plugin in anthropics/knowledge-work-plugins has a guide, "Retrieve Meeting Details and Subscribe to Events", and it recommends Pattern 3 (REST API + Meeting SDK events) for exactly this kind of work. It lists four situations for the pattern: building a custom meeting UI with real-time updates, tracking participants in the meeting, letting a user join a meeting from your web app, and real-time UI state updates such as active speaker or video on/off. Your participant list and speaker highlight fall under the second and fourth.